A security lead writing a rollout report wants to state that no Claude Code session can escape the company's HIPAA configuration now that the policy file is on every laptop. That claim would overreach.

The recommended managed settings for Claude Enterprise organizations are these four keys:

```json
{
  "forceLoginMethod": "claudeai",
  "forceLoginOrgUUID": "xxxxxxxx-xxxx-xxxx-xxxx-xxxxxxxxxxxx",
  "allowedProviders": ["anthropic"],
  "cleanupPeriodDays": 30
}
```

Even with all four deployed, some Claude Code sessions can still run without the HIPAA configuration. Claude Console sign-ins and federation credentials are among them, so the lead should review what Claude Code checks for each sign-in path and credential. If the organization also uses server-managed settings, an Owner should add the same keys there. The support article Unified Claude Coverage for HIPAA customers explains whether the Business Associate Agreement covers a session that runs without the configuration.